**Personal connectors and Claude Tag**

Personal connectors are the tools that a user links to their own claude.ai account, and each user manages their own. For Claude Tag, the Claude participant that works in a team's Slack channels on Team and Enterprise plans, these connectors determine which of a user's own tools apply in that user's one-to-one direct messages with Claude Tag. They can also serve the user's own tasks in a Slack channel or group DM, but only after the user allows it.